A travel company must move dozens of services to a new framework, and its staff engineer wants several AI agents working at once, each owning one service from start to finish. Anthropic's April 2026 article on multi-agent coordination patterns uses such a migration to illustrate the agent teams pattern. A coordinator spawns multiple worker agents as independent processes. These workers, called teammates, claim tasks from a shared queue, work on them autonomously across multiple steps, and signal completion. In the migration example, the coordinator assigns each service to a teammate, which handles dependency updates, code changes, test fixes and validation. The coordinator then collects the completed migrations and runs integration tests across the full system. Anthropic recommends the pattern when subtasks are independent and benefit from sustained, multi-step work.